**Workspace save rejected my EFS bucket. The single failed check begins "Another organization's External Storage". New bucket or support?**

Look at which storage setting displays the error, because Enterprise Frontier Safeguards (EFS, in beta) handles the two differently for Amazon S3 buckets. An error under **Safety Case and Transcript storage** goes to your Anthropic account team. An error under **Sealed Safety Data storage** is one you resolve yourself: choose a new bucket name, with a KMS key and roles that belong to it alone, and restart from **Connect storage** in the Claude Console. This split applies only when that check is the sole failure. For any other failed check, correct the cause and save the workspace again.